**Review notes: a rollout plan for Covered Models under Legacy ZDR**

A team on Claude Platform drafted a plan around its application for Enterprise Frontier Safeguards (EFS), which is in beta. The application also covers a data retention exemption for Covered Models, the models that require data retention. Each quoted plan item is followed by the reviewer's comment.

*"The exemption will enable zero data retention in our second organization."*
It won't. The exemption applies where Legacy zero data retention (Legacy ZDR) is already present, and there it permits supported Covered Models under Legacy ZDR.

*"We can use Covered Models without retention as soon as we submit."*
With no existing exemption, Covered Models come only with data retention during review. An organization with Legacy ZDR may enable 30-day retention for a workspace, and Anthropic then retains the prompts and responses there.

*"The 30-day retention will switch off when we're approved."*
It persists past approval. Someone must change it on the Console's Data retention page.

*"We'll guess internal or customer use for our cloud accounts and fix it later."*
The Verification Portal, where the application lives, can ask this as you link each account. Changing the answer may need a support request, so confirm real usage first.

*"Any approval message means we can accept the EFS terms."*
Read the wording. **Approved** with **Finish setup** leads to setup. **You're approved** with **Set up organizations** means the EFS terms aren't open to the company. In that case the exemption remains obtainable during setup where Legacy ZDR applies, and getting EFS starts with clicking **Contact support**.